**Writing a runbook for on-call: at what point does a 404 from the Compliance API organization settings call become something to escalate to Anthropic?**

After one check. When `GET /v1/compliance/organizations/{organization_id}/settings` returns 404, compare the ID with the results of List organizations. That step catches an invalid UUID or an organization your key doesn't cover, both of which produce the same `not_found_error` body.

If an ID you know to be good still returns 404, the remaining cause is that the settings endpoint is not enabled for your parent organization. At that point, contact your Anthropic representative. Have on-call include the `request-id` response header value when escalating to support.